The "4Ds" is the short name for the four parts of the AI Fluency Framework: Delegation, Description, Discernment, and Diligence. Claude Academy's course "AI Fluency for educators" connects these four to the work of teaching. By the end of the course, participants should be able to explain how each of the 4Ds applies to teaching practice.